**I planned to sort streamed chunks by subagent using `parent_tool_use_id`, since the type says `string | null`. It's null on every event. Is that a bug?**

No, that is the expected behavior. In the TypeScript Agent SDK, `SDKPartialAssistantMessage` (the `stream_event` message you get when `includePartialMessages` is true) always has `parent_tool_use_id` set to `null`, whatever the declared type suggests. Stream events are emitted for the main session only, so none of them belong to a subagent.

You have two ways to tell which subagent produced something. One is to read complete messages, which carry both `agent_id` and `parent_tool_use_id`. The other is to enable `forwardSubagentText`, which delivers subagent text and thinking to you as complete messages.